**Comparison: the skills behind Zoom backend automation**

"Backend Automation with Server-to-Server OAuth" is a use-case guide in the general skill of the Zoom plugin, a partner-built Claude plugin kept in the GitHub repository anthropics/knowledge-work-plugins. It explains how to automate Zoom account operations using Server-to-Server (S2S) OAuth, a form of machine-to-machine authentication, and it divides the work among three of the plugin's skills.

| Skill | Standing in the guide | What it covers |
|---|---|---|
| oauth | Required, primary | S2S OAuth, token management and caching |
| zoom-rest-api | Required | Account management and reporting endpoints |
| webhooks | Listed among skills used | Real-time event notifications |

The guide's weekly report function shows where the two required skills meet.

```javascript
async function generateWeeklyReport() {
  const token = await getZoomToken();

  const response = await axios.get(
    'https://api.zoom.us/v2/report/users',
    {
      params: {
        from: startOfWeek(),
        to: endOfWeek()
      },
      headers: { Authorization: `Bearer ${token}` }
    }
  );

  return response.data.users;
}
```

Its first line relies on `getZoomToken()`, the token helper that the guide places under the oauth skill. The rest falls under zoom-rest-api: a GET to the `report/users` endpoint, bounded by `from` and `to` parameters for the start and end of the week and authorized with a Bearer token. The function hands back the `users` field of the response. For more on the reporting endpoints, the guide directs the reader onward to the zoom-rest-api skill.